**Is the prefix being reused or written again?**

After enabling prompt caching on the Claude API, a developer wants to know whether each call reuses stored content or creates a fresh entry. The response answers this directly. The number of tokens pulled from the cache for that request shows reuse, and it is reported as `cache_read_input_tokens`. The number of tokens stored in a newly created entry shows a write, and it is reported as `cache_creation_input_tokens`. Look for both inside `usage` on an ordinary response; a streamed response delivers them in its `message_start` event.